Aisha leads a small backend team and has set aside an hour to write down what Claude Code should know about their service. She is unsure which knowledge deserves the space.

The file is `CLAUDE.md`, which Claude Code reads automatically each session, and five kinds of content belong in it:

- **Commands** to build, test, lint and run locally. Claude will execute these, so they must be accurate.
- **Conventions** for naming, error handling and file layout, plus "we use X, not Y" decisions.
- **Architecture** in about three sentences: the major pieces and how they communicate.
- **Hard constraints.**
- **Known gotchas** that every new engineer trips on.

Her constraints part might read:

```markdown
## Hard constraints
- Never write to the production database from tests.
- All API routes need auth middleware.
- Do not edit `generated/`.
```